# Case Study: Pruning an Overgrown Memory Directory in a Study Assistant

Consider a hypothetical study app that uses the Claude API memory tool (`memory_20250818`), through which Claude keeps files under `/memories` and the app executes each file operation. After a term of use, the directory holds stale quiz logs and notes unrelated to the chemistry course. The developer makes three changes.

**1. Reinforce organization.** Claude's tool description already calls for an organized memory directory, so the developer had rightly left that out of the prompt. Because clutter built up regardless, the prompt now asks Claude to keep the folder up-to-date, coherent and organized, to rename or delete files that have lost their relevance, and to avoid new files unless they are necessary.

**2. Limit the subject matter.** A prompt can steer what goes into memory, so one sentence is added: "Only write down information relevant to organic chemistry in your memory system."

**3. Check `delete` before inviting cleanup.** The handler should be ready for calls like this one:

```json
{"command": "delete", "path": "/memories/quiz_logs"}
```

For a directory, `delete` is recursive: the folder and all its contents go. The recommended replies are `Successfully deleted /memories/quiz_logs` and, when nothing is at that path, `Error: The path /memories/quiz_logs does not exist`. A call whose path is `/memories` itself should be rejected. The tool description tells Claude that it cannot delete the root, and the handler should enforce that rule too.

The prompt changes do not replace security work. Since the application performs every requested operation, safeguards such as path validation, file size caps and periodic removal of long-unused files belong to the developer.